**Q: I'm new to MCP. What are the basic building blocks a server exposes, and how do they differ?**

An MCP (Model Context Protocol) server has three core building blocks, called primitives: tools, resources and prompts. What separates them is which part of the application stack is in control of each one. The model controls tools, so Claude decides when a tool gets called. Your application code controls resources, so the app decides when to fetch that data and what to do with it. The user controls prompts, which run when a person triggers them through the interface. When you design an MCP server feature, ask who should start it: the model, the app or the person using the app. The answer points to the matching primitive.